**Starting permission mode in VS Code and better-performing path suggestions**

Choosing which permission mode a new conversation begins in became configurable in the Claude Code VS Code extension with version 2.0.34, through an added setting. File path suggestions also improved in performance in that Claude Code release. The changelog credits the improvement to a native fuzzy finder based on Rust.